A data engineer picked up yesterday's Claude Code conversation with `claude --continue` and found that the MCP server she had loaded at launch was missing. Claude Code restores the conversation but not launch flags like these, so any `claude --continue` or `claude --resume` needs them again:

- MCP servers: `--mcp-config`
- Plugins: `--plugin-dir`
- Directories: `--add-dir`
- Extra settings: `--settings`
- Fallback models: `--fallback-model`
- Tool access: `--tools`, `--allowedTools`, `--disallowedTools`

Her fix is to run `claude --continue` with the same `--mcp-config` flag she started with. Two cases work the other way, and both involve background sessions: don't repeat launch flags when reopening a background session while it is still running, or when resuming it by full session ID with `--bg` after it stops.